**Q: I was going to guess the audience for our client assertions, probably the auth hostname. Close enough for signing in with Claude?**

Don't guess it. A client assertion is the short-lived JWT with which your back end authenticates your app, and in the beta of signing in with Claude its `aud` claim must equal the app's **Expected audience** exactly.

To get the value, open the app's **Client authentication** tab in the Claude Console, select your **Identity provider**, set the **Subject pattern** or claim conditions, and click **Save**. The tab displays the **Expected audience** after that save. Copy it into your identity provider's configuration so that the assertions it issues to your back end carry precisely that audience.